**A streaming chat client whose warm-up call fails**

Consider a chat service whose shared request builder turns streaming on for every call to the Claude Messages API. Its startup call, meant only to load the system prompt into the prompt cache, comes back as an `invalid_request_error`. The cause is that the call asks for streamed output while allowing zero output tokens, and the API refuses that pairing. Cache pre-warming with `max_tokens: 0` has to be sent without `stream: true`, so the builder needs to omit that setting for the warm-up call.